Under preserved thinking, a `thinking` block in a Claude Messages API conversation stays valid on one condition: everything that comes before it must remain unchanged. That earlier history has three parts, which are the `system` prompt, the `tools`, and the preceding messages. If application code edits any of the three, the `thinking` blocks that follow the edit are invalidated. Developers who build multi-turn requests therefore need to know whether their code ever modifies content that an existing `thinking` block already follows.